**Showing progress text in a Claude Fable 5.2 interface**

An interface that displayed the model's remarks between tool calls read them from `text` blocks on Claude Opus 5. Claude Fable 5.2 puts that narration in `thinking` blocks instead, so the rendering code should draw the `thinking` blocks that aren't empty. The Messages API request also needs a setting so the text is delivered. Set `thinking.display` to `"updates"` (beta) for progress updates alone, or to `"summarized"` for the updates along with reasoning.